**Spend exports and analytics only show claude.ai projects that people actually used. How do I list the untouched ones too?**

Call List projects in the Compliance API. It returns every claude.ai project, including projects that nobody has used and classic projects that were deleted. Read each project's ID from the `id` field; that differs from the Claude Enterprise Analytics API, which names the field `project_id`.

Two things must be in place: the Compliance API turned on, and the `read:compliance_user_data` scope. That scope can read every chat, file, and project in your organization, so hold it on a different key from the one that calls the beta project tag endpoints.